**A live eval suite**

"Live suite" is how Claude Academy's AI-native SDLC playbook describes the evals that test an agent such as Claude Code, where each eval is a prompt plus checks that define an acceptable result. The suite is not written once and frozen. As models improve, cases that used to discriminate between good and bad agent work stop doing so. New cases must therefore be added, and they arise from ongoing monitoring.